**`error.details.error_code` in Sign Out User responses**

`error.details.error_code` is the field of the response body that holds the specific code when the Claude API's Sign Out User endpoint refuses a request. A refusal has status `400` or `403` and says why, for example `cannot_sign_out_self` with `400`. The endpoint, `POST /v1/organizations/users/{user_id}/sign_out`, can also return `sandbox_egress_restricted` with `403`, as well as the general HTTP errors that any method can return. It is in beta for Claude Enterprise organizations.